**No partial arguments while streaming a browser agent**

Code that reads a streamed Claude response never sees half of a URL for `navigate` or a fragment of a click target. The arguments of each browser action come through whole, as one finished `input_json_delta` per call. This whole-input-only behavior is a limitation of the browser use tool, `browser_toolset_20260801`. Sending the `fine-grained-tool-streaming-2025-05-14` beta header doesn't change it: the Claude API rejects that header on a request with the toolset and returns an `invalid_request_error`.